The diff panel in Claude Code, which shows file changes beside the conversation in fullscreen rendering (v2.1.287 or later), can open without a command. It appears on its own once Claude starts editing files if the terminal is at least 144 columns wide. After you've opened it yourself with `/diff`, later sessions open it as soon as Claude edits a file in any terminal wide enough to fit it, which means at least 110 columns. Closing the panel keeps it closed, in this session and later ones, until you run `/diff` again.